**`ant apply .` versus `ant apply <file>` for files of no known kind**

`ant apply .` (`ant` CLI 1.30.0 or later) walks the directory and skips every file whose Claude API resource kind it can't infer from a top-level `type` field, its directory, or its name. READMEs and CI configuration are typical examples. Passing such a file by name changes the outcome, and the format decides how. An unmatched Markdown file is applied as an agent. An unmatched YAML or JSON file is an error.